**Comma-separated values in `anthropic-beta`**

`anthropic-beta` accepts several beta names at once, separated by commas. A Messages API request that uses the MCP connector (beta) to reach remote Model Context Protocol servers puts its one `mcp-client` name there, next to the names of any other beta features it needs:

```
anthropic-beta: mcp-client-2026-09-15,inline-tools-2026-09-15
```

Only one of the names should start with `mcp-client`. Python SDK users pass the same names as items of the `betas` list on `client.beta.messages.create`.